**Inherited an Agent Skill whose description reads `Helps with documents`. It extracts PDF content, fills forms and merges files. How would you rewrite that line?**

Replace it completely. `Helps with documents` is one of the vague descriptions to avoid, since it says neither what the Skill does in concrete terms nor when to use it, and Claude relies on the `description` field to select a Skill. Anthropic's PDF Processing example fits your feature set:

```yaml
description: Extract text and tables from PDF files, fill forms, merge documents. Use when working with PDF files or when the user mentions PDFs, forms, or document extraction.
```

Three capabilities come first: extraction of text and tables, form filling, and merging. The triggers follow: work on PDF files, or a user mentioning PDFs, forms or document extraction.